Claude for Teachers became available to U.S. K-12 schools and districts on August 28, 2026, when Anthropic released it to them as a free Enterprise offering. The offering includes premium Claude capabilities, such as teaching skills grounded in learning science and a direct connection to academic standards in all 50 states. Qualifying organizations can use Claude for Teachers for free through July 30, 2028.